A recipe-app developer creates a meal-planning agent and fills in only its list of helpers, assuming that anything left unmentioned stays off. Later she finds that the agent is also able to launch large background jobs.

In Claude Managed Agents (beta), an agent created with the `multiagent_20261001` type gives every omitted member of the `multiagent` block its default:

- `workflows` is enabled, so the agent can start workflow runs, which are background programs that run many agents in phases.
- `subagents` is enabled, so the agent can delegate tasks to other agents.
- `advisor` is disabled, so the agent has no model to consult mid-turn.

Leaving `workflows` out therefore left it on. To keep runs off, she writes `workflows: {"type": "disabled"}`. An advisor has to be requested with `advisor: {"type": "enabled", "model": ...}`. This type is not offered on Amazon Bedrock.